Beta testers of a Windows app for architecture reviews send Hana four requests. They want to see a colleague's presented desktop, to see who is silenced, to read typed messages, and to be told when someone's picture fails to load.

Four `IZoomVideoSDKDelegate` callbacks in the Zoom Video SDK for Windows match the list; the delegate is the interface that receives SDK events. An app subscribes to screen share in `onUserShareStatusChanged`, using its `shareAction` parameter. `onUserAudioStatusChanged` tracks mute/unmute, `onChatNewMessageNotify` handles chat messages, and `onVideoCanvasSubscribeFail` handles video subscription failures.

```cpp
void onUserShareStatusChanged(IZoomVideoSDKShareHelper* helper,
                              IZoomVideoSDKUser* user,
                              IZoomVideoSDKShareAction* shareAction) override {}
void onUserAudioStatusChanged(IZoomVideoSDKAudioHelper* helper,
                              IVideoSDKVector<IZoomVideoSDKUser*>* userList) override {}
void onChatNewMessageNotify(IZoomVideoSDKChatHelper* helper,
                            IZoomVideoSDKChatMessage* messageItem) override {}
void onVideoCanvasSubscribeFail(ZoomVideoSDKSubscribeFailReason reason,
                                IZoomVideoSDKUser* user, void* handle) override {}
```

Hana fills in each empty body. All four appear among the ten callbacks that the Zoom plugin's delegate methods reference ranks as most important.